**Q: A user started coding with Claude at 23:30 UTC and carried on past midnight in the same chat. How does the Claude Enterprise Analytics API treat that under the newer session rule?**

Under the rule introduced on November 20, 2026 for chats in Chat and Cowork unified, a session was bounded by the UTC day. It began the first time that day that Claude successfully ran a Bash command, created a file, or edited a file in the chat, and it ended when the UTC day ended.

Your user's session closed at midnight UTC. A new one started the next day only once Claude succeeded at one of those three actions again. The rule reached chats gradually, so a given chat could still have been following the previous rule.